**`skill_display_name` is null and it isn't someone's private skill. Bug?**

Probably not. Besides members' own skills, the Claude Enterprise Get Skill Usage endpoint (`GET /v1/organizations/analytics/skills`) returns a null `skill_display_name` in four situations. First, plugin skills provided by Anthropic are not resolved. Second, the name of an organization skill or plugin may no longer be findable, for instance because it has since been deleted. Third, `skill_name` may already be a display name, in which case you can show that value as it is. Fourth, display-name resolution may not be enabled for your organization. Check the row's `skill_name` first, since a readable value there explains the null immediately.